A build engineer wants changes to her company's Anthropic organization to roll out automatically after a merge. Nobody is at a keyboard when that job runs, so she has to work out which kind of credential it should use.

The job runs the Anthropic Terraform provider, and its README addresses this case directly: in a pipeline, use a workload identity federation profile with the `org:admin` scope. The README lists the interactive `ant auth login` command for work at a terminal, and it reserves an Admin API key in `ANTHROPIC_API_KEY` for users who can use neither of the other two methods.

She sets up the workload identity federation profile with `org:admin`, and she makes sure that `ANTHROPIC_API_KEY` and `ANTHROPIC_AUTH_TOKEN` are unset in the pipeline, because the provider uses those variables first. The job then runs `terraform init` and `terraform apply`.